Offering both `web_fetch` and a user-defined `run_command` tool in a Claude API request does not mean every response calls both. If a response calls only `run_command`, code written for mixed server and client turns remains correct. It gathers the client `tool_use` blocks, runs them, and sends the response back with a user message of results under the same `tools`. A client-only turn follows that same continuation path of returning `tool_result` blocks.